**Ruby, PHP, Java, Go, Rust, and C/C++ in Claude Code cloud sessions**

Beyond Python and Node.js, Claude Code cloud sessions include these language toolchains out of the box:

- **Ruby:** 3.1, 3.2, and 3.3 with gem, bundler, and rbenv
- **PHP:** 8.3 with Composer
- **Java:** OpenJDK 21 with Maven and Gradle
- **Go:** with module support
- **Rust:** rustc and cargo
- **C/C++:** GCC, Clang, cmake, ninja, and conan

A toolchain outside the pre-installed set is added with the cloud environment's setup script, which runs before Claude starts working.